One hard-coded number, 5,000 reasoning tokens, serves every request in a theater lighting assistant on Claude Opus 4.5. It covers both renaming a single cue and replanning a whole show for a smaller rig. The developer picked it by guesswork and wants better starting points.

For extended thinking, the legacy Messages API mode that sets `budget_tokens` on each request, the starting value depends on the task. Short tasks such as the cue rename start near the 1,024-token minimum. Complex ones such as the replan start at 16,000 or more, with `max_tokens` set above the budget. From there the developer adjusts according to results. A larger budget allows more reasoning, but returns diminish and latency grows.

Budgets over 32,000 tokens should go through batch processing to avoid timeouts. Extended thinking is deprecated and unsupported on Claude 4.7 and later models.